**Multi-turn rules on Claude Sonnet 5.6, in four lines**

Multi-turn code on Claude Sonnet 5.6 follows four migration rules, whatever model it ran on before:

- When thinking blocks from earlier responses are sent back, earlier turns, the system prompt, and tools stay as they were.
- Taking a tool away mid-conversation is done with `tool_removal` blocks.
- A conversation that changes models is sent with its full history.
- Agents that clear tool results are tested on the new model.